The Affinity MCP server, the link between Claude and the Affinity by Canva desktop app, includes four script tools and two rendering tools among the eleven on its Claude marketplace listing. The script tools are `execute_script`, `list_library_scripts`, `read_library_script` and `save_script_to_library`. The rendering tools are `render_spread` and `render_selection`. The listing also says that favourite workflows can be saved as reusable scripts in Affinity's Scripting panel.